Saved checkpoints are the source of protection against a rewritten history in the Access Transparency transparency log (beta, Anthropic's Compliance API). A checkpoint is a signed statement committing to the log's entries. Its signature by a key listed among Anthropic's published key fingerprints proves that it came from Anthropic's log. A consistency proof, which shows append-only growth, from the checkpoint you saved last time proves that the history you already observed only grew.